The `brief-section-drafter` skill in the litigation-legal plugin of Anthropic's claude-for-legal repository treats oral advocacy (rebuttal, closing, argument) as strategic work. It says to pick the 3-4 points that matter most, concede or ignore the weak ones, and lead with the strongest, since a tribunal remembers the first two minutes and the last two. In oral advocacy, it warns, "too thorough" reads as unfocused. When the task is a response to a multi-issue submission, Claude is to tell the user which issues it would press and which it would let go.